Two parts of a ski resort's software care whether Claude has finished the weekly staffing report: a manager's live page that stays open, and a batch job that wakes once an hour.

Claude Managed Agents (beta) has a method for each. The report is an outcome, a goal sent as `user.define_outcome` and scored against a rubric by a separate grader, and its status can be followed by streaming or by polling.

The live page suits streaming: it reads the session's event stream (`sessions.events.stream`) and watches for `span.outcome_evaluation_end`, which carries `result` and `explanation` for each graded iteration. The batch job suits polling: it retrieves the session with `client.beta.sessions.retrieve` in the Python SDK and reads `outcome_evaluations`, where each entry has an `outcome_id` and a `result`.

On the stream, an evaluation event with `needs_revision` means the session is still running, so that event alone shouldn't end the loop.